# Worked example: an ad campaign with Runway Agent

Runway Agent is the Claude-powered agent at the center of Runway Creative, an AI platform for video, images and audio. This example follows an imagined company that sells a travel mug, using the capabilities that Runway describes in its Claude Marketplace listing.

**The brief.** A marketer writes a brief, which here is a description of the product and its audience: an insulated mug, aimed at people who commute by train. Runway Agent's role is to convert such a brief into a plan, build the assets and put the finished piece together.

**The first output.** The marketer has not specified a creative angle. According to the listing, Runway Agent finds the angle itself and then builds ads, product videos and social posts that are sized for every placement.

**The revision.** On reviewing a product video, the marketer decides that it starts too slowly and that the narration doesn't suit the mug. Editing is done by asking, so the marketer requests a punchier opening and a different voiceover, and Runway Agent revises the piece. A request for a new look would be made in the same way.

**The expansion.** Suppose one ad turns out to be the winner. The listing calls the next step "Scale what works" and says that Runway Agent turns a winning ad into new hooks, formats and languages for every channel. For the mug campaign, the marketer would take the successful ad as the basis for those variations.